A team on Claude Opus 4.6 that wants lower prices and more recent knowledge can get both while keeping the 1M-token context window and the 128K max output. Input drops from $5 to $4 per million tokens, output drops from $25 to $20, and the reliable knowledge cutoff moves from May 2025 to October 2026. The model with these values is Claude Opus 5.6, which always uses adaptive thinking, the mode where the model chooses how much to think.